**Add Claude here in Claude Tag**

**Add Claude here** creates the Claude Tag settings page for a public Slack channel that Claude hasn't joined yet. To reach it, type at least two characters of the channel's name in the search field on the **Channels** tab. Public channels that lack a page appear under **Channels Claude isn't in**. After selecting **Add Claude here**, add bundles of access to the new page. Despite its label, the option doesn't put Claude in the channel, so the page's settings take effect only when someone adds Claude to the channel in Slack.